A prompt's opening line should leave Claude with no ambiguity about the task, and it should do so in simple language. Claude Academy's course on Claude with Google Cloud's Vertex AI names two principles for reaching that goal: clarity and directness. A writer who applies both turns a loose opening like "What should this person eat?" into "Generate a one-day meal plan for an athlete that meets their dietary restrictions."